What earns an NDA a GREEN, YELLOW or RED result depends on the positions a team has recorded in `~/.claude/plugins/config/claude-for-legal/commercial-legal/CLAUDE.md`. The meanings of the labels stay fixed: signature routing for GREEN, lawyer attention to particular items for YELLOW, and a halt until legal is consulted for RED. This split between stable bucket definitions and playbook-supplied criteria is how Claude is told to triage inbound non-disclosure agreements by nda-review, a skill in the commercial-legal plugin of Anthropic's claude-for-legal repository.